Preserving thinking blocks is a Claude API requirement for requests that combine thinking with tool use. A `thinking` block is a content block holding a summary of Claude's thinking, or an empty field when `display` is `"omitted"`. The caller must pass the last assistant message's `thinking` blocks back to the API, even empty ones. The method is to resend the response's entire `content` array, unchanged, along with the tool result. In the Anthropic Python SDK, the assistant entry in `messages` looks like this:

```python
{"role": "assistant", "content": response.content}
```